**Code review: history handling in a Claude API chat service with thinking**

The change under review builds follow-up requests for Claude Sonnet 5.5 with thinking and prompt caching. Thinking blocks are the reasoning content that Claude returned earlier. The proposed request layout is:

```text
User:      first question
Assistant: [text]                       (thinking 1 removed by the app)
User:      second question
Assistant: [thinking 2, cache_control] [text]
User:      third question
```

**Comment 1: drop the manual removal.** Send the thinking blocks back and let the model's default decide which stay in the context. No application code needs to delete them. If the default doesn't suit, thinking block clearing changes it in either direction and handles progress updates too.

**Comment 2: move the breakpoint.** `cache_control` isn't allowed on a thinking block. A breakpoint placed later caches the block along with the other content before it:

```text
User:      first question
Assistant: [thinking 1] [text]
User:      second question
Assistant: [thinking 2] [text]
User:      [text, cache breakpoint]
```

Those cached blocks will still count as input tokens when read, although they aren't shown again.

**Comment 3: hold the thinking settings steady.** Thinking settings and effort are part of the prompt. A different `thinking.type` or `budget_tokens` makes the messages miss the cache, and tools and system prompt can miss too, depending on the model. Treat any change to type, budget or top-level effort as invalidating everything.

**Comment 4: use the adjustments that preserve the cache.** Tools, system prompt and messages stay cached when `display` changes, when a value is set to its default, when per-message effort is appended, or when guidance goes into the latest user message.